**The deployment is waiting, and Claude won't release it**

Hannah manages releases and is away from her desk when a production deployment pauses for sign-off. She types in the Slack channel, "Claude, approve the deploy," and Claude reports that the request was refused with a `403`.

The refusal is expected in Claude Tag. Acting as the Claude GitHub App, Claude can't approve a GitHub Actions workflow run that's waiting on approval, and it can't approve the run's pending deployments. This holds even in a repository granted **Read and write**. Approving either one releases a checkpoint that GitHub inserted for a person.

Hannah needs to open the repository on github.com, go to its **Actions** tab, and give the approval there. Claude can still read the workflow run from the channel and report how it turns out.